A full inventory of claude.ai project IDs, down to unused projects and deleted classic ones, comes with broad access. The scope involved, `read:compliance_user_data`, lets a key read all of the organization's chats, files, and projects. For that reason, an organization uses two keys: one holding this scope for the lookup, and another for setting tags through the beta project tag endpoints. The lookup itself is List projects in the Compliance API, which must be turned on and which returns each ID in `id`.